# How to format and comment in Claude Docs using only the keyboard

Claude Docs is the feature for writing rich-text documents with Claude and your collaborators. The steps below assume that focus, the spot where your keystrokes go, is in a doc's text.

**Apply formatting from the toolbar.** Select text and press Cmd+F6 (Ctrl+F6 on Windows). You need this shortcut because Tab from the text never reaches the formatting toolbar. Focus remains in the toolbar after you use a formatting button, so you can apply a second format straight away. If your screen reader's own cursor arrives at the toolbar by another route, some buttons, such as "Comment" and "Link," ask you to press the shortcut first.

**Add a comment.**

1. Select the text you want to comment on.
2. Press Cmd+Option+M (Ctrl+Alt+M on Windows) to open the "Add a comment" box with focus inside it.
3. Type the comment. Use Shift+Return for a new line and @ to mention someone.
4. Press Return to post. Focus moves to the comment you just added.

Escape in the box discards the draft and returns you to the text with your selection intact. Where Claude is available in the doc, a "Send to Claude" checkbox sits before the send button. It's selected at first, and afterward it keeps the state you last gave it in that doc.

**Read comments.** Press Escape to leave the text, then press Tab until you reach them. If the list of doc tabs (the doc's notebook-style sections) is shown beside the text, you pass it first. When comments appear as margin icons, each Tab goes to the next icon and Return opens it. When they sit beside the text, Tab moves onto them once, the Down and Up arrows move between them, and Return or Space opens one. Inside an open comment, Return enters the reply field and Escape closes it.